**What was the penalty if an existing MCP group never wrote its charter?**

It would be considered inactive and subject to retirement. That consequence comes from SEP-2149, the Model Context Protocol (MCP) governance proposal created 2025-01-15, which now has Final status. It applied to both Working Groups, which produce deliverables such as SEPs and code, and Interest Groups, which facilitate discussion and gather requirements.

The deadline was 8 weeks, counted from the SEP's acceptance rather than from its creation date. Groups that existed at acceptance were grandfathered in as valid and did not need to re-apply, but they still had to produce a charter conforming to the SEP's template, documenting their mission, scope, leadership and work, inside that window.